To set up a one-on-one meeting that repeats, get a shared agenda ready or revise it, or find out which meetings lie ahead, a Windmill user can ask Claude directly. Creating recurring 1:1s, prepping and updating shared agendas and checking upcoming meetings are the three 1:1 features offered in the Claude marketplace by the Windmill HR connector.